**FlitIQ — FMCSA Carrier Intelligence: an overview**

FlitIQ — FMCSA Carrier Intelligence is a plugin listed in the Claude marketplace. It lets a user look up U.S. motor carriers, check their CSA safety scores, verify their insurance, and save carriers to a FlitIQ pipeline, all from inside Claude. Using it requires a FlitIQ Pro or Team subscription.

The plugin extends an existing product. According to its marketplace listing, FlitIQ is an FMCSA carrier intelligence tool for brokers, shippers, and 3PLs, who use it to vet motor carriers before they book a load. FlitIQ has a web app and an iOS app, and the plugin, which is an MCP plugin, gives Claude access to the same data that those two apps use.

The listing describes that data in six categories:

1. Carrier identity.
2. CSA BASIC scores.
3. Real insurance carrier names and policy detail, covering BIPD primary/excess, cargo, and trust.
4. Recent inspections.
5. Recent crashes.
6. Operating authority, given per docket.

The word "carrier" has two meanings here. A motor carrier is the company being vetted, while an insurance carrier is the insurer named in the insurance data. The wording of the categories also matters: the inspection and crash data are described as recent, the insurance data includes policy detail as well as insurer names, and operating authority is reported on a per-docket basis.